Ingrid inherits a Rust document pipeline whose requests to the Claude API carry a long list of opt-in header values collected over two years. She wants to know which to keep.

As a breaking change, version 0.2.0 of the Anthropic SDK for Rust, released on 2026-12-16, removed deprecated beta header values. Ingrid should delete these from her requests:

- `message-batches-2024-09-24`
- `prompt-caching-2024-07-31`
- `pdfs-2024-09-25`
- `token-counting-2024-11-01`
- `token-efficient-tools-2025-02-19`
- `extended-cache-ttl-2025-04-11`
- `cache-diagnosis-2026-04-07`
- `ce-user-management-2026-07-13`

Two values need different treatment. `files-api-2025-04-14` and `skills-2025-10-02` select the beta response shapes, so her code may depend on them. She passes those two as strings until she has followed the Files API and Skills migration guides.